# Troubleshooting: a Claude Code allow rule has no effect

**Symptom.** You added a rule to `permissions.allow`, the array of rule strings that lists the tool uses Claude Code approves without asking, yet the tool still prompts or is blocked. A well-formed entry looks like `{"permissions": {"allow": ["Read(~/.zshrc)"]}}`. Work through these causes.

**The folder isn't trusted yet.** The array is valid in user, project, local and managed settings, but rules in a project's `.claude/settings.json` wait for the workspace trust dialog. Accept the dialog for that folder and Claude Code applies them.

**A deny or ask rule matches first.** Evaluation runs `deny`, then `ask`, then `allow`, and stops at the first match. Making the allow rule narrower doesn't help, because Claude Code ignores how specific each rule is. If `ask` contains `Bash` and `allow` contains `Bash(npm run *)`, the ask rule is reached first. Remove or narrow the earlier rule.

**You tried to override a block from the command line.** The `--allowedTools` flag adds allow rules that last for one session. They are still allow rules, so a deny rule in any settings file continues to block a tool it names. The fix is in the file that holds the deny rule.

**The wildcard is in the wrong part of an MCP rule.** Rules for MCP tools begin with the prefix `mcp__<server>__`, followed by the tool name. In an allow rule, `*` is permitted only in the tool name and never in the server name. Spell the server out and put the wildcard after it:

```json
{
  "permissions": {
    "allow": ["mcp__github__get_*"]
  }
}
```